**Q: Experienced with the Claude API, new to user profiles. What's the flow in TypeScript, start to finish?**

It takes two steps in the TypeScript SDK. First, get a profile from the `client.userProfiles` namespace, which is non-beta and offers `.create(...)`, `.retrieve(id)` and `.list()`. Second, pass the returned profile's id as `user_profile_id` when you call `client.messages.create`:

```typescript
const response = await client.messages.create({
  model: "claude-opus-5-6",
  max_tokens: 16000,
  user_profile_id: profileId,
  messages: [{ role: "user", content: "What is the capital of France?" }],
});
```

Here `profileId` holds the id of a profile obtained through `client.userProfiles`. That field is what attaches the profile to the request.